A certificate earned on anthropic.skilljar.com becomes a completion badge, dated as originally issued, once it reaches Claude Academy. Every certificate makes the move, along with nearly every course, though a learner partway through an unfinished course loses their position in it. All of this happens through the Skilljar import that Claude Academy provides for history from Anthropic's old course site.